"Export spend report" is a button on the Claude Enterprise Analytics page that produces a per-user, per-model spend report as a CSV file. It sits on the Overview tab, in the spend section titled "How much is Claude costing?" The available ranges are MTD (month to date), last month, last 90 days, or a custom range reaching up to 90 days back. The export is intended for a one-off detailed breakdown.